When a CI runner's in-app Workforce Identity or Entra ID sign-in in Claude Code lasts only until its token expires, the remedy is a credential that belongs to the computer itself. The administrator puts that credential in managed settings and includes the organization's ID there, since a computer lacking the ID disregards the Enterprise Admin Console entirely. The short lifetime comes from an identity provider that sent no refresh token, which Claude Code needs for renewal. One setting that causes this is **Omit offline_access**, when it's on.